**Q: No exit tickets, no data on my class. What does `k12-lesson-differentiation` assume about my struggling science students?**

When no formative assessment data is available, the science reference for Anthropic's `k12-lesson-differentiation` skill falls back on a default below-level profile with four traits.

The student has observational access to the phenomenon but cannot yet name the mechanism, described as "perceptual access without explanatory language." The student likely holds at least one common misconception for the lesson's DCI (disciplinary core idea). An observation is within reach, but the student needs structure to connect it to a model or a CER (claim, evidence, reasoning) explanation independently. Finally, the proximate conceptual prerequisite for the lesson may not be secure. The default below-level scaffolding is designed around this assumed student.